**Giving every Claude API request the full prior context (Python)**

During multi-step tool use, each turn should see what came earlier: the user's request, the tool calls already made, and their results. Writing out a fresh array by hand works for one follow-up, but a loop of unknown length calls for a different approach. Keep one Python list alive across iterations, add new turns to its end, and send it as the `messages` argument every time. Here `response` is the latest reply from `claude-opus-5-6`, `tool_results` holds that turn's `tool_result` blocks, `tools` holds the definitions, and `client` is the Anthropic SDK client.

```python
messages.append({"role": "assistant", "content": response.content})
messages.append({"role": "user", "content": tool_results})

response = client.messages.create(
    model="claude-opus-5-6",
    max_tokens=1024,
    tools=tools,
    messages=messages,
)
```